**A blank branch variable versus a nonexistent branch**

A pipeline that fills the branch name from an unset variable may send an empty string, and marketplace validation in the Claude Enterprise Plugins API rejects that with `400`. So do names like `fix#12` or `main..dev`. The field involved is `ref` on `validate_repository`, limited to 255 characters from ASCII letters, digits, `.`, `_`, `-`, `+` and `/`, with no `..`.

```python
import anthropic

client = anthropic.Anthropic()

report = client.organization.plugin_marketplaces.validate_repository(
    repository_url="https://github.com/example-org/claude-plugins",
    ref="feature/never-pushed",
)
```

If the repository lacks the branch in this Python SDK call, no HTTP error occurs. The report has `valid: false` and a `manifest_error` about the missing branch.